Claude Models on Google Cloud (Google managed) has a caching difference for Resumable Messages, a beta feature for resuming a turn. On this platform, two things can cause another prompt cache write: the order of a request's JSON fields, and a change to `max_tokens`. The SDK spelling of that parameter is `maxTokens` in PHP, `.maxTokens()` in Java, and `MaxTokens` in C# and Go.